**Get RBAC Role (Claude API, beta organization endpoint)**

Get RBAC Role is a beta organization endpoint of the Claude API that retrieves one RBAC Role by its ID. The request uses GET, and the ID of the wanted role takes the place of the `{rbac_role_id}` placeholder at the end of the path. It addresses a single role, whereas `GET /v1/organizations/rbac_roles` lists the roles in the organization.

```
GET /v1/organizations/rbac_roles/{rbac_role_id}
```